**Worked Example: Diagnosing a Debugging Session in Claude Code**

This hypothetical session applies guidance from Lydia Hallie, a member of technical staff on the Claude Code team, published July 7, 2026. The effort level is the setting for how much work Claude does on a request.

**First run.** A developer supplies clear context about a bug but has set effort below the model's default. Claude returns a wrong fix, and the developer notices that it skipped a file and never ran the tests. Hallie's question is "did it not try hard enough, or did it not know enough?" Skipped files, unrun tests and unchecked work point to too little trying, so the developer raises effort. That remedy is most relevant in exactly this case, where the chosen level was below the default.

**Second run.** Claude lists three hypotheses, and the first check finds the bug. The task list is revised mid-run, and Claude states that the remaining checks aren't needed. Hallie describes this as typical: the plan updates with results, and steps such as "investigate hypotheses 2 and 3" may no longer be necessary.

**An alternative outcome.** Had Claude clearly tried and still failed, the answer would be that it did not know enough, which signals a larger model. Hallie's analogy helps here. Sonnet at high effort is a really good generalist with a whole afternoon to read, run and double-check, but with less recognition of having seen the problem before. Opus at low effort is five minutes with an expert who knows the gotchas but reads quickly. Fable, even at low effort, is the specialist whose glance catches what everyone else missed.

Hallie offers the question as a way to pick a starting point, not a hard rule, and says users should usually begin with the defaults.